**Using the Python streaming helper, I only loop over text chunks. How do I get at the cache diagnostics result afterwards?**

Call `stream.get_final_message()` once you have consumed `stream.text_stream`, then inspect `.diagnostics` exactly as you would on a non-streaming Claude API response. In this Anthropic Python SDK example, `r1` is the previous response (sent with a `diagnostics` object), `SYSTEM` is the same system prompt, and `messages` holds the history plus the new user turn.

```python
with client.beta.messages.stream(
    model="claude-opus-5-6",
    max_tokens=1024,
    cache_control={"type": "ephemeral"},
    system=SYSTEM,
    messages=messages,
    diagnostics={"previous_message_id": r1.id},
) as stream:
    for text in stream.text_stream:
        print(text, end="", flush=True)
    r2 = stream.get_final_message()

if r2.diagnostics is None:
    print("No divergence detected.")
elif r2.diagnostics.cache_miss_reason is None:
    print("Comparison still pending.")
else:
    print(r2.diagnostics.cache_miss_reason.type)
```

The three branches cover no divergence, a pending comparison and a reported reason.